Contract surveyors work for a construction firm under the email domain of a sister business. A developer wants their sign-outs and device enrollments in the firm's activity report and is ready to claim that domain on Friday afternoon.

Verifying the domain is the right mechanism. Claude Platform's Compliance API Activity Feed records account-level activities, the ones that belong to a member's account, for members on domains that the parent organization has verified.

The step has a side effect on sign-in. If the parent organization requires single sign-on (SSO), the newly verified domain requires it too, for the same products. Everyone with an email address on that domain must then sign in with SSO, whether or not they are a member. Anyone who is not set up in the identity provider cannot sign in. The developer should first confirm that the sister business's people are set up there.